**Paging through the Claude API model list**

A request to the beta `GET /v1/models` endpoint returns 20 items per page unless told otherwise, and any page size between 1 and 1000 can be chosen through `limit`. Moving between pages relies on cursors, which are object IDs. To step forward, pass the response's `last_id` as `after_id`. To step back, pass `first_id` as `before_id`. The `has_more` field shows whether further results exist in the requested direction.

```bash
curl "https://api.anthropic.com/v1/models?after_id=$LAST_ID" \
    -H 'anthropic-version: 2026-10-21' \
    -H "Authorization: Bearer $ANTHROPIC_API_KEY"
```